**Q: Our firm has years of emails and meetings recorded in Affinity, plus relationship scores. If I add the Affinity plugin, am I right that Claude can draw on that history while we chat?**

Yes, according to the Affinity listing in the Claude marketplace. In the listing's words, "Every email captured, every meeting logged, every relationship scored by your firm is now available directly in the conversation." That claim covers three kinds of data from the user's firm: captured emails, logged meetings and scored relationships. The listing also says users can prepare for meetings with their actual notes and interaction history, and its tools include `get_meetings` and `get_relationship_strengths`.